**ActiveCampaign connector: contact tools**

The ActiveCampaign connector for Claude includes a group of tools for contacts. Its Claude marketplace listing names these seven:

```
list_contacts
get_contact
create_or_update_contact
update_contact
get_top_contacts
get_contact_score_values
list_contact_activities
```

Two further tools on the listing concern bulk imports:

```
bulk_import_contacts
bulk_import_status_list
```

These nine names are part of a larger set, which the listing puts at 390+ tools.